# Migration checklist: adding an MDM policy over a Claude Code managed settings file

An MDM policy (the macOS plist or the HKLM registry key) outranks `managed-settings.json`. When you add one to machines that already have the file, sort the file's keys before rollout.

**Move the login keys.** On a machine with both, login keys belong in the MDM policy. Once Claude Code would select the policy over the file, login keys left in the file are ignored, and `managedSourcesBehavior: "merge"` doesn't restore them.

**Expect MCP denials in the file to persist.** The file remains an admin source, like the MDM policy and remote settings. Its `deniedMcpServers` entries and a `true` for `disableClaudeAiConnectors` keep applying on v2.1.273 or later. Delete any that you no longer want.

**Look for leftover `false` values.** `useAutoModeDuringPlan`, `syncClaudeAiSkills` and `syncClaudeAiPlugins` can only deny, so a `false` in the old file keeps the behavior off. If one machine still differs after cleanup, check that developer's user and local settings, where a `false` also counts. For `useAutoModeDuringPlan` on v2.1.314 or later, a user or local file left out with an option such as `--setting-sources` is disregarded.

**Recheck everything if the policy names a helper.** A `policyHelper` is an executable that computes managed settings at startup. The `managedSettings` object it emits replaces most settings in the policy or file and, apart from a few keys, becomes the session's only managed settings, including for keys otherwise read from every admin source. Copy the values of `forceLoginOrgUUID`, `forceLoginMethod`, `forceLoginGatewayUrl` and `gatewayInternalNetworks` into that output.